**Q: My connector was already in the Claude directory before the new submission portal arrived. I think I can leave it alone. True?**

True. According to Anthropic's September 25, 2026 announcement, developers with an existing skill, connector, or plugin on the Claude directory do not need to make any changes. That covers all three listing types, including your connector.

The portal you mention is the directory submission portal, announced that day, through which developers submit plugins to the Claude directory, track them through review, and see usage analytics once they are live. Anthropic also said the directory would continue to list skills and MCP connectors.